**Checking and removing devices enrolled for Remote Control**

To see which browsers, phones, or desktop apps are enrolled to steer your Claude Code Remote Control sessions, or to drop one you no longer want, go to your account settings on claude.ai. You'll find enrolled devices identified by name, platform, and the date of enrollment, though browsers enrolled in the background by a device-bound sign-in may be absent. Removal takes effect at once by revoking that device's credential, but it isn't permanent, since re-enrollment remains possible afterward. The list is the **Trusted devices** section of claude.ai/settings/account.